`~/.claude/plugins/config/claude-for-legal/legal-builder-hub/CLAUDE.md` is the configuration file of the Legal Builder Hub plugin, the community-skill installer in Anthropic's `claude-for-legal` repository. The file survives plugin updates. It contains a default registry list, meaning the GitHub registries of community skills, which ships empty except for `lpm-skills`. Users add registries they trust either by running `/legal-builder-hub:registry-browser` or by editing the file themselves.